**Q: Claude Code keeps asking me to approve harmless read-only commands. Must I write an allowlist by hand?**

You can have it generated. Run the bundled skill:

```
/fewer-permission-prompts
```

It scans your transcripts for the read-only Bash and MCP tool calls that come up commonly, then adds a prioritized allowlist to the project's `.claude/settings.json`. The result is fewer permission prompts. Two details define its scope: it looks for read-only calls, and the file it edits is the project settings file. To set approval rules yourself, Claude Code also has `/permissions`.